No other model steps in automatically after Claude Fable 5.2 (`claude-fable-5-2`) refuses a Claude API request; by default the request just ends there. A developer can change that outcome so the API repeats the identical request on a second model, within the one call, whenever a policy decline occurs. The opt-in is the beta server-side parameter `fallbacks`. It cannot be used with the Batches API or on Amazon Bedrock, Vertex AI or Microsoft Foundry, and the docs don't list it for Claude Platform on AWS.